# Qt and GTK compared for Zoom SDK desktop apps on Linux

Zoom's native SDKs are written in C++, and a Linux desktop app calls them directly from a GUI toolkit. The "SDK Wrappers and GUI Integration" guide in the partner-built Zoom plugin for Claude, kept in Anthropic's knowledge-work-plugins repository, compares the two toolkits it covers, Qt and GTK, on six aspects.

| Aspect | Qt | GTK |
|---|---|---|
| Language | C++ (native) | C++ (GTKmm wrapper) |
| Video rendering | QPainter / QImage | SDL2 / Cairo |
| Threading | Signals/Slots + QMetaObject | Glib main loop + idle callbacks |
| Build system | CMake / qmake | CMake |
| Look and feel | Platform-native | GTK theme |
| Learning curve | Moderate | Moderate |

Both columns lead to C++ code, but by different routes. Qt is used natively from C++, whereas a GTK app reaches the toolkit through the GTKmm wrapper.

Video is drawn with different tools. A Qt app relies on QPainter and QImage, while a GTK app turns to SDL2 or Cairo.

Threading follows each toolkit's own event model. On the Qt side the guide names signals and slots together with QMetaObject. On the GTK side it names the Glib main loop together with idle callbacks.

CMake is listed for both toolkits, and Qt alone has qmake as a second option. In appearance, the guide describes Qt apps as platform-native and GTK apps as following the GTK theme. The one row with no difference is the learning curve, which the guide rates as moderate for each.